A Model Context Protocol (MCP) group that wants to operate under different rules cannot get there by editing its own charter. All MCP working groups and interest groups follow one shared set of operating rules, which charters cannot override, and the required route for changing that set is a Process SEP, where SEP stands for Specification Enhancement Proposal. The proposal that adopted these shared rules is SEP-2149.